**Q: While a person takes five minutes over one approval, are the agent's other custom tool calls stuck in line? I'm using the Claude Managed Agents reference loop in Python.**

No. The reference custom tool loop answers calls side by side, so an open approval prompt and other tool runs can be in progress together. For that, you supply two helpers as `async` functions: `call_tool(name, input)`, which runs the tool, and `approved_by_user(name, input)`, which gets the person's decision. The loop awaits each of them:

```python
approved = await approved_by_user(call.name, call.input)
```

```python
text = await call_tool(call.name, call.input)
```

If you're porting helpers from the simple streaming loop, where they are called without `await`, convert both to `async def`. The loop uses `AsyncAnthropic` and needs Python 3.11+ and `anthropic` 2.19.0+.